At a consulting firm, the budget owner tracks who has asked for a higher Claude spending cap in a hand-kept spreadsheet, and it still lists people who resigned months ago.

The Claude Enterprise Admin API can feed that list instead. It is in public beta for Enterprise organizations with usage credits enabled. `GET /v1/organizations/spend_limit_increase_requests` lists spend limit increase requests, the asks that members submit for a higher limit, and needs a key with the `read:spend_limits` scope.

```bash
curl "https://api.anthropic.com/v1/organizations/spend_limit_increase_requests" \
  -H "x-api-key: $ANTHROPIC_ADMIN_KEY"
```

The response holds a `data` array ordered by `created_at` descending, so the newest request comes first. It also holds `next_page`, an opaque cursor for fetching more rows, which is null when no pages remain. Requests from people who are no longer members of the organization are excluded, so the former employees never appear.